**Q: We have two Anthropic organizations that share one Google Cloud project. I assumed both could enable data controls on it, but the second one gets a 409. What's going on?**

Only one organization at a time can have data controls (the encryption key and storage bucket settings for Claude on Google Cloud's Agent Platform) turned on for a project. The Claude API beta endpoint Update Google-Managed Project Data Controls returns `gcp_project_controlled_by_another_organization` with HTTP 409 when another organization has controls turned on for that Google Cloud project.

The same error appears when the other organization turned its controls off recently, so switching them off does not free the project at once. The error message says how long to wait. The organization making the update must also have proved that it owns the project.